### `default_config` says off, `configs` says on: which wins?

**Asked:** Reviewing a pull request for our Claude Managed Agents setup. This looks contradictory to me, and I'd expect the "disabled" default to shut off bash too. Am I right?

```json
{
  "type": "agent_toolset_20260401",
  "default_config": { "enabled": false },
  "configs": [
    { "name": "bash", "enabled": true }
  ]
}
```

**Answered:** No, `bash` ends up enabled. In the built-in toolset of Claude Managed Agents (beta), `agent_toolset_20260401`, the `default_config` object is a baseline that applies to every tool in the set. An entry in `configs` targets a single tool and overrides that baseline. Here the baseline disables all eight tools, the per-tool entry re-enables `bash`, and the remaining seven keep the default and stay off.